**Bundling a local MCP server as one file in a directory plugin**

To ship a local MCP server as a file inside an `org-plugins/` plugin for Claude Desktop on 3P, three conditions apply. The app must be version 20.10192.0 or later, since older versions won't start these files from that directory. The file must need no setting from the user, such as an API key. And `plugin.json` must reference it by its path from the plugin's folder, where the file is placed, and not by a web address:

```json
"mcpServers": "./internal-search.mcpb"
```

Such a `.mcpb` or `.dxt` file is called a desktop extension.